An independent real estate appraiser delegates long research jobs most days, while his business partner hands off work from morning to night. Both are wondering which individual subscription fits them.

Two plans above Pro include Claude Cowork, Anthropic's product for handing Claude multi-step work in chosen files and tools. The Max plan costs $100 per month, and Anthropic positions it for everyday use on longer, more complex tasks, which describes the appraiser. Ultra costs $200 per month and includes even more Cowork. Anthropic calls it best for power users who hand off work throughout the day, so it is the closer fit for his partner.

On both plans, usage limits apply and the listed price does not include applicable tax. Anthropic also notes that prices and plans are subject to change at its discretion.